A developer at an insurance-quoting service keeps getting `400` when requesting Anthropic's signed access records, and the URL looks correct to her.

The Access Transparency transparency log endpoints, in beta on the Compliance API, return `400` for account state as well as request mistakes. She can work through these checks:

- The `anthropic-version` value is empty or is not an available version.
- `organization_id` is malformed, or it was left out while using a parent-organization key.
- The request includes an unknown query parameter, or one of the endpoint's own parameters is invalid.
- The Compliance API is not enabled.
- The Compliance API is enabled for the organization but not for its parent, while the key covers the whole parent organization.

The first three are visible in the request itself. The last two depend on Compliance API enablement and on what the key covers.